Over 40 million trips and delivery orders a day pass through Uber's real-time marketplace, and the team protecting its data, riders, drivers and couriers is led by Chief Information Security Officer Philip Martin. His views on monitoring and observability for AI agents, and on how Uber's open-source tools work alongside Enterprise Frontier Safeguards, appeared on October 13, 2026 in an Anthropic Perspectives interview titled "Uber's CISO on building an insider threat program for AI."